**Unsure whether a scheduling job takes one tool call or several?**

You don't have to settle that before writing the program. With `claude-opus-5-6` on the Claude Messages API, the number of calls follows from the way Claude breaks the task down: one booking may finish it, or Claude may book an event, look at the confirmation and book a second. A program hardcoded to send one request plus one follow-up only fits the first case. Code that repeats the tool cycle while `stop_reason` is `"tool_use"` fits both, and that pattern is the agentic loop.